A freelance developer, Hana, gets login details for a client's neglected server, which the client suspects was broken into. She'd like Claude to look through the code there, and reasons that she can disconnect quickly if anything seems wrong.

Claude Desktop's SSH sessions run Claude Code on a remote machine, but they are meant only for machines that you trust. Someone who has taken over the remote machine can act as Hana in Claude, and that remains possible even after she disconnects, so a short visit doesn't protect her. While she's connected, the risk extends further: that person can also use some of Claude's tools on her own computer. Since Hana has reason to doubt this server, she doesn't add it as an SSH connection in Claude Desktop.